Can a live answer keep flowing on screen if a different model has to step in partway? A developer of a wilderness first-aid study app asks this before adding a backup model. His interface prints text as it arrives, and he fears he will have to wait for complete answers instead.

He won't need to give up live text. Server-side fallback on the Claude API, where the move to another model happens on the server, can be used together with streaming. The application shows text as it streams, and it can mark the point in the response where another model takes over, for instance with a divider of his own design in the transcript. It can also find the model that answered. Anthropic's example "Streaming a response with server-side fallback" shows this with a sample and its result.